**I sent two requests in a batch and `succeeded` says 0. Shouldn't it say 2, since both were accepted?**

Zero is the expected value at that point. A Message Batch object from the Message Batches API includes `request_counts`, which has five fields: `processing`, `succeeded`, `errored`, `canceled` and `expired`. When a batch of two requests has just been created, both are counted under `processing` and the remaining four fields are 0:

```json
{
  "request_counts": {
    "processing": 2,
    "succeeded": 0,
    "errored": 0,
    "canceled": 0,
    "expired": 0
  }
}
```

Creating the batch only starts asynchronous processing, which is why its `processing_status` reads `in_progress` at this stage. That status updates to `ended` once all requests in the batch have finished processing and results are ready.